Two brothers run a drain and pipe repair business and spend the day under sinks. Requests from prospective customers arrive on several sites while their hands are full. By evening they still have to copy each one into their scheduling software and reply.

Zapier for Home Services, a plugin in the Claude marketplace, has a component for this called `new-lead-intake`. A lead here is a new inquiry from a potential customer. The component does three things through Zapier. It captures new home service leads from Yelp, Angi, Thumbtack, CallRail and Facebook Lead Ads. It adds them to Jobber, Housecall Pro or ServiceTitan. It then texts them back fast.

For the brothers, a request that comes in on Yelp would be captured, added to their Housecall Pro account and answered by text, which covers both the copying and the first reply.